**Recovering after auto mode halts on missing verdicts**

If the server keeps returning responses that lack a safety verdict, Claude Code's auto mode can end the turn instead of continuing to deny actions one by one. The stop notice cites the last 10 responses. Resuming takes only a new message from you, which prompts Claude to make another attempt and resets the response count. The notice also offers switching out of auto mode as an alternative. It begins `Auto mode is unavailable — the server returned no safety verdict`, and Claude Code stops turns like this from v2.1.280 on.